A tutoring app wants students to see an explanation appear while it is being written. The developer opened the session's stream and saw no partial text, then looked for fragments in the session's history and found none there either.

Claude Managed Agents (beta) offers event deltas, which are stream-only preview events. The server emits them only on stream connections that opt in, and the connection can be session-level or per-thread. The opt-in parameter is `event_deltas`, with these spellings:

| Client | Name |
| --- | --- |
| curl | `event_deltas[]` |
| CLI | `--event-delta` |
| Java, PHP | `eventDeltas` |
| C#, Go | `EventDeltas` |

Setting the parameter when opening the stream turns on the previews. The server never persists them to the session's event history, so the app must consume them live and cannot fetch them afterward by listing events.